If `stdout` is absent from a code execution result in a Claude API response, check which kind of result the block holds. A `code_execution_tool_result` block carries output from sandboxed code execution and can occur when another tool, such as `web_search_20260209` or later by default, lists code execution in `allowed_callers`. When its content is an `encrypted_code_execution_result`, a differently named field stands in for `stdout`, and that field is `encrypted_stdout`.